**Q: I'm tinkering with a rough first draft of a custom skill on my work Claude account. If I upload it, does everybody at the company see it right away? Can our admin open it and read it?**

No on both counts. A custom skill that you upload to Claude, meaning one you made to teach Claude your own workflow, isn't visible to colleagues until you share it.

Admins have partial visibility. They can see the names of your uploaded skills and each skill's sharing status, but not the skill's files. So your admin can tell that the draft exists, what it's called, and whether you've shared it. When it's ready, Team and Enterprise plans let you share it.